The SEC Compliance Checklist for Client-Facing Content is a reference file for the compliance skill in Claude for Financial Advisors, Anthropic's plugin of ready-to-run advisor workflows for Claude Cowork. It is stored at `skills/compliance/references/sec-compliance-checklist.md` in the GitHub repository anthropics/claude-for-financial-advisors. The checklist calls itself a snapshot of the rules as of July 2026. For high-stakes reviews, it says to verify against current SEC guidance, and it names two places to look: the sec.gov Marketing Rule FAQ and the Division of Examinations Risk Alerts.